Page images of a museum catalogue are coming out larger than the archivist wants, and she would also like PNG files with more telling names. She is working from the example DOCX skill, a set of custom instructions for Claude printed in Anthropic's November 19, 2025 article "How to create Skills". Its command for turning PDF pages into images is:

```bash
pdftoppm -jpeg -r 150 document.pdf page
```

Three parts of that line answer her questions. The option `-r 150` sets the resolution to 150 DPI, and the skill says to adjust it to balance quality against size. The option `-jpeg` selects JPEG output, and `-png` replaces it when PNG is preferred. The final argument, here `page`, is the prefix for the output files, which is why they are named `page-1.jpg`, `page-2.jpg` and so on.